Permissions come first, the workspace check second, and the customer's approval last. That order gets own tokens for a customer of a Claude Platform Linked billing app, a beta feature. Enable **Offline access** and `billing:attribution` on the **Permissions** tab, then verify that a default workspace is set for the app. Finally, with the customer still linked and their current user profile reused, have them approve again for `billing:attribution offline_access`. The sequence is meant for customers who approved only the deprecated scope `org:billing_attribution`.